Even with `event_deltas[]` set correctly, a Claude Managed Agents (beta) stream can deliver no `event_start` or `event_delta` at all. This happens in a multiagent session when the turn took place on a different thread from the one being streamed, since previews are limited to the thread a connection reads. The session-level stream previews the primary thread, and a child thread's previews never cross over to it. To locate the thread that did the work, call `GET /v1/sessions/{session_id}/threads`.